**"Effort cannot change when thinking is disabled": triggers and fix**

The 400 error saying that effort cannot change when thinking is disabled comes from per-message effort, the Claude API beta that changes effort through a `system` message. It appears in these cases:

* Claude Opus 5 or Claude Haiku 5.5 with `thinking: {"type": "disabled"}`
* Claude Sonnet 5.5 with `thinking: {"type": "between_tools"}`

Either of two changes avoids it: send `thinking: {"type": "adaptive"}`, or leave the `thinking` field out. The C# and Go SDKs call that field `Thinking`.